**Q: Surely a picture doesn't count as "content" for ordering purposes? My async chart-rendering tool on the Claude Messages API finishes, and I put the chart image first so Claude sees it before the tool's completion result.**

A: An image counts just as text does. Your tool call was first answered with a running result (`status: "running"`), so the completion that you send afterward is a late result: a further `tool_result` block for the same call. In a request that uses async tools, late results have to come before any other content. With the chart image ahead of that block, the Messages API returns a 400 `invalid_request_error` containing `` `tool_result` blocks must come before other content ``, and it does so before calling Claude. Send the late `tool_result` block first and place the image after it.